**Which span covers a session resource request**

Requests about a single session resource go to `/v1/sessions/{session_id}/resources/{resource_id}` in the Sessions API. There, a `DELETE` is traced as `anthropic.sessions.resources.delete`, a `POST` as `anthropic.sessions.resources.update`, and a `GET` as `anthropic.sessions.resources.retrieve`. Requests to the collection path `/v1/sessions/{session_id}/resources` have two names: `GET` becomes `anthropic.sessions.resources.list`, and `POST` becomes `anthropic.sessions.resources.add`. Both the Anthropic SDK and the Claude API name their OpenTelemetry spans this way.